Input token management is the first latency lever listed in the Claude Cookbook notebook "Latency Optimization on the Claude API". It begins with sending fewer tokens on each call. After that, prompt caching stops the Claude API from reprocessing the same prefix (the unchanged opening portion of a prompt) on every request. Two more techniques belong to the lever: pre-warming the cache, and using message threads so that the conversation does not have to be resent.